**The `fallback` content block in the Claude Messages API**

A `fallback` content block marks a switch point in a response produced by server-side fallback, the beta feature (header `server-side-fallback-2026-06-01`, on the Claude API and Claude Platform on AWS) that retries classifier-blocked Claude Fable 5 turns on Claude Opus 4.8. It looks like this:

```json
{ "type": "fallback", "from": { "model": "claude-fable-5" }, "to": { "model": "claude-opus-4-8" } }
```

`from.model` is the model that ran and was blocked, and `to.model` is the one that took over. Looping over `response.content` and keeping blocks whose `type` is `"fallback"` lists those hops. A turn routed directly to the fallback model, because an earlier turn fell back, has no such block.